**Java and Rust dependencies for Claude Platform on AWS? I figured `anthropic-java` alone was enough.**

Java needs two artifacts for the beta Claude Platform on AWS client: `anthropic-java` and `anthropic-java-aws`, both at version 3.27.0. In Gradle:

```kotlin
implementation("com.anthropic:anthropic-java:3.27.0")
implementation("com.anthropic:anthropic-java-aws:3.27.0")
```

With Maven, declare two `<dependency>` blocks with groupId `com.anthropic`, those same two artifactIds, and version `3.27.0`.

Rust takes two commands. The first adds the `anthropic` crate with its `aws` feature enabled, and the second adds `tokio` with the `macros` and `rt-multi-thread` features:

```bash
cargo add anthropic --features aws
cargo add tokio --features macros,rt-multi-thread
```

Afterwards, Java code uses `AwsBackend` and Rust code uses `aws::Client`.